The retirement commitment for Claude Opus 4.6 reads "not sooner than February 5, 2027." That wording sets a lower bound and does not schedule a shutdown: the model stays in service at least until that day, and its retirement could come later. The date falls exactly one year after the model's release on February 5, 2026. Claude Opus 4.6 currently has the status Active (legacy).